Where should an Android app that uses the Zoom Video SDK have its tokens created? On the backend, and strictly so, which leaves the Android app with no part in creating them. That answer is the first of four design guidelines for Android in the Video SDK skill of the Zoom plugin, a partner-built Claude plugin for planning, building and debugging Zoom integrations that is published in Anthropic's knowledge-work-plugins repository on GitHub.